The message "restricted by your organization's settings" appears in Claude Code when a user selects a model that the organization has restricted. It dates from release 2.1.187 of June 23, 2026. Switching from `/model` to `--model`, `ANTHROPIC_MODEL` or the model picker does not avoid it, because that release applied the same feature to all four: org-configured model restrictions.